Repeatedly trying to open new Claude accounts with one email address, while also having a deleted account, leads to a particular error during account creation. A person in that position is told: "The email you used is either associated with an existing account or an account that was active within the last 30 days." When a user quotes this text and asks why it appeared, the explanation is the deleted account together with the multiple attempts made under the same address.